While building a freight-quote agent, a developer writes one helper for replying to calls his code handles. It puts the call's ID under a single key, both when reporting an approval and when returning the quote, since the ID is identical in the two messages.

In Claude Managed Agents (beta), the value is shared but the field name differs. A call to a custom tool, one the client executes, arrives as an `agent.custom_tool_use` event, and both replies point at its `id`. The approval decision, `user.tool_confirmation`, puts it in `tool_use_id`. The output, `user.custom_tool_result`, puts it in `custom_tool_use_id`. In TypeScript:

```typescript
await client.beta.sessions.events.send(session.id, {
  events: [{ type: "user.tool_confirmation", tool_use_id: event.id, result: "allow" }],
});
await client.beta.sessions.events.send(session.id, {
  events: [
    {
      type: "user.custom_tool_result",
      custom_tool_use_id: event.id,
      content: [{ type: "text", text: "Quote ready." }],
    },
  ],
});
```

His helper has to pick the key by event type.